**`connectMediaWithRetry` in the Zoom plugin's RTMS bot example**

`connectMediaWithRetry(mediaUrl, signalingWs)` opens the media WebSocket in the RTMS (Real-Time Media Streams) bot example of the Zoom plugin in anthropics/knowledge-work-plugins. Its retry pattern matches the one used for signaling: up to `connection_max_attempts` tries, a wait of `connection_retry_delay_ms` between them, and a thrown error if all fail. After `connectMediaSocket(mediaUrl)` succeeds, it subscribes to streams and then starts keep-alive on that media socket.

```javascript
const ws = await connectMediaSocket(mediaUrl);
console.log('[MEDIA] Connected successfully');
subscribeToStreams(ws);
setupKeepAlive(ws);
return ws;
```